At a weather-data nonprofit, Arjun works inside a Google Cloud project and is signed in with gcloud. He has a skill ID and wants its details, but he can't work out where the project and workspace belong in the request.

On Google Cloud (Anthropic managed), both go in the URL of the Get Skill call. The host is `claude.googleapis.com`, the location segment is `global`, and `/v1/skills/$SKILL_ID` follows an `invoke` segment:

```bash
curl https://claude.googleapis.com/v1/projects/$ANTHROPIC_GOOGLE_CLOUD_PROJECT/locations/global/workspaces/$ANTHROPIC_GOOGLE_CLOUD_WORKSPACE_ID/invoke/v1/skills/$SKILL_ID \
    -H 'anthropic-version: 2026-10-21' \
    -H "Authorization: Bearer $(gcloud auth application-default print-access-token)"
```

The Bearer value here is an access token printed by `gcloud auth application-default print-access-token`, substituted inline when the command runs. Arjun sets the project, workspace and skill variables, and the request returns the Skill object.